# Worked example: fixing a bug from a phone with Claude Code Remote Control

Priya left a Claude Code v2.1.345 session running in an interactive terminal on her laptop, with feature-flag fetching on and Remote Control active. Remote Control lets the Claude mobile app steer that local session, so she continues from the train.

She first attaches three log files and describes the bug. One file can't be downloaded to the laptop. Claude still receives her message and the two files that made it, and Claude Code adds `[1 of 3 attachments did not arrive]` in place of the third.

To adjust the model and effort, she passes values as arguments, since from mobile and web these replace the terminal's picker and slider:

```text
/model sonnet
/effort high
```

Next she asks for a plan. `/plan` and `/subtask` work from mobile and web starting in v2.1.345, provided feature-flag fetching is on, with the task written as the argument:

```text
/plan fix the auth bug
```

Later she runs `/context` and then `/compact`. Both belong to the text-output commands that work remotely, along with `/clear`, `/usage`, `/usage-credits`, `/recap`, `/exit`, and `/reload-plugins`. The last two work for her only because the session runs in an interactive terminal.

Typing `/resume` from the phone does not work, because it is a local-only command. `/claude-api` is local-only as well, although Claude can still load that skill automatically while she works from mobile or web.